`ANTHROPIC_API_KEY`, when left behind after a move to Workload Identity Federation, silently overrides federation, because the Anthropic SDK's credential precedence ranks it higher. The workload goes on authenticating to the Claude API with the static key, not with a short-lived federated token. Unset the variable in the container environment, in CI secrets and in shell profiles. The CLI reports which source won:

```bash
ant auth status
```